**Q: Some of the cautionary framing in the legal-clinic plugin's outputs feels repetitive. Which pieces is a clinic supposed to keep, and why?**

The customize skill in the legal-clinic plugin of anthropics/claude-for-legal calls five safeguards "load-bearing" and says they should not be removed:

- the "NOT final work product" framing on `/draft`
- plain-language standards on client-facing outputs
- "does NOT decide case acceptance" on `/client-intake`
- "NOT substantive advice" on `/client-letter`
- the scaffold-not-analysis framing on `/memo`

The skill's reason is that students ship work product. In its words, "if the safeguards go, the risk of student work reaching a client without supervisor review goes up."